**Who AI Fluency for Scientists (beta) is for**

AI Fluency for Scientists (beta), a Claude Academy course, is written for working scientists in the life sciences, whether their work is at the bench, computational or clinical. Learners need no prior experience with AI. Individual lessons run from 2 to 7 minutes, and most of them are hands-on exercises that the learner carries out in Claude.